After the treatment chapters of her study plan were generated, a regulatory affairs specialist goes looking for one combined document to send to a colleague. It does not exist, and the file describing the product looks unchanged. She suspects something failed.

Nothing went wrong. Step 3 of the clinical-trial-protocol skill in Anthropic's anthropics/healthcare repository leaves two files for later. `waypoints/intervention_metadata.json` will be updated after Step 4 completes. `waypoints/02_protocol_draft.md` will be created by Step 4's concatenation, which joins the protocol parts together.

Step 3 touches two other files. It creates `waypoints/03_protocol_intervention.md` with Sections 6-7 and updates `waypoints/02_protocol_metadata.json` to mark the step complete. To get the combined draft, the specialist continues to Step 4.